Most lab-equipment manuals pass cleanly through a parser that asks Claude Opus 5.6 for specifications in a fixed JSON shape. Now and then the HTTP call succeeds, no exception is raised, and the database insert breaks on data that doesn't fit.

The status code alone is not enough here. On Claude Opus 5.6 and Claude Sonnet 5.6, output that never matches its schema comes back as a 200, and the failure is reported in the response's `stop_reason`:

```json
{
  "stop_reason": "schema_enforcement_failed"
}
```

The parser should read `stop_reason` on every successful response and skip the insert when it holds that value.

Amazon Bedrock reports the same situation differently: there it is a 400. A parser that runs on both Bedrock and another platform needs to handle the 200 with this stop reason and the 400.